An owner might ask, "can you make me a Canva version of the Jun 5 email?" Even a direct request like that does not lead to a generated design. Claude explains that emails stay text-only since the Canva email path yields placeholder graphics, suggests that the owner build the design directly in Canva, and offers help with writing the copy. That redirect is prescribed by the social-content-engine skill, part of Anthropic's small-business plugin.